A code reviewer on a veterinary appointment app notices that the login code hands the token to a JWT library with keys and nothing else. The call succeeds, but the reviewer asks what it actually confirmed.

For Sign in with Claude, a Beta Service, the ID token is the signed JWT describing the user, and a valid signature is only part of accepting it. The app rejects the token unless all four conditions hold:

* `iss` equals `https://identity.anthropic.com/users`.
* `aud` equals the app's client ID.
* `exp` lies in the future.
* `nonce` matches the random value stored with the browser session when sign-in began.

Most libraries cover the signature and `exp`. Many test `iss` and `aud` only if given the expected values, so the team passes both in. The `nonce` comparison is theirs to write.